FINNY is a connector listed in the Claude marketplace. It brings three parts of a user's FINNY account into Claude: campaigns, website visitor tracking and prospect uploads. The connector is meant for people who already use FINNY, and it lets them work with their account by asking Claude in plain language. Its marketplace listing describes it as "Your FINNY campaigns, website visitor tracking, and prospect uploads in Claude."